**Q: A colleague told me the Agent Skills spec requires skills to be stored in `.agents/skills/`. Is my client non-compliant if it uses its own folder?**

Your colleague has mixed up a convention with a requirement. The Agent Skills specification does not mandate where skill directories live. It defines only what goes inside them, so the specification doesn't rule out a client-specific folder.

The `.agents/skills/` paths (`<project>/.agents/skills/` and `~/.agents/skills/`) are a widely adopted convention for sharing skills across clients. Scanning them has a practical payoff: skills installed by other compliant clients become visible to your client automatically, and vice versa. Consider scanning both your client's native directory and `.agents/skills/` in each scope.